A school timetabling tool has run on `claude-sonnet-4-6` for a while, with the API pruning stale room-availability lookups from long planning chats. Before moving to `claude-sonnet-5-6`, the developer wants to know whether that pruning will still be offered.

It will. Context editing, the beta feature that clears selected content from a growing conversation, is available on all supported Claude models, and both of these are among them. Others include `claude-opus-5-6`, `claude-haiku-5-5`, `claude-haiku-4-5-20251001`, `claude-fable-5-2` and `claude-mythos-5-2`. Requests enable it with the beta header `context-management-2025-06-27`, and the edit `{"type": "clear_tool_uses_20250919"}` clears old tool results.

One thing does vary by model class: how earlier thinking blocks are treated when a request omits `clear_thinking_20251015`. Claude Sonnet 4.6 and later keep all prior thinking, while Claude Haiku 4.5 and earlier keep it only for the turn in progress. Code spanning several classes should include that strategy and set `keep` explicitly.